`~/.claude/themes/dracula.json` is an example of a custom Claude Code theme file. It sets the display label to Dracula, starts from the built-in `dark` preset, and overrides three color tokens: `claude` for the prompt accent, `error` for error text, and `success` for success text. All other tokens keep their values from the `dark` preset.

```json
{
  "name": "Dracula",
  "base": "dark",
  "overrides": {
    "claude": "#bd93f9",
    "error": "#ff5555",
    "success": "#50fa7b"
  }
}
```